No Claude model accepts a request whose input, taken by itself, is bigger than the context window. A conversation history that has grown past the window together with the newest user message is an example. Whichever model you call, the Claude API rejects the request with status 400 and an `invalid_request_error` reading "prompt is too long". Estimating usage beforehand with the token counting API helps you stay under the limit.